An insurance quoting prototype written in Python is being ported to a Go service and a Java batch job. Searching both SDKs for the setting that decides whether Claude calls a function turns up nothing under the Python name.

The setting exists in each Claude SDK under a different spelling. Python writes `tool_choice`, Java and PHP write `toolChoice`, and C# and Go write `ToolChoice`. The value is an object whose `type` is `auto` (Claude decides), `any` (Claude must call some tool), `tool` (Claude must call the one you name) or `none` (no tool calls). The `tool` type also takes the tool's `name`, as in the prototype's Python line for Claude Opus 5:

```python
tool_choice={"type": "tool", "name": "get_weather"}
```

The `any` and `tool` types return a 400 error on Claude Fable 5.2 and 5.1, Mythos 5.2 and 5.1, Opus 5.6 and 5.5, and Sonnet 5.6 and 5.5.